**From a channel reminder to an enforced refusal**

A pinned message at a 3D printing marketplace asks that model files never be sent to `uploads.example.com`. The host is still reachable by Claude, so a developer wants requests refused at the network level.

A block domain entry in a Claude Tag Bundle refuses requests to a host that Claude could otherwise reach. With the Python SDK, pass the Bundle's `capp_` ID, the hosts, and the action:

```python
client = anthropic.Anthropic()

domain = client.beta.organization.claude_tag.bundles.domains.create(
    "capp_011CZkZjLP1cWxj5EtMmdgbq",
    match={"hosts": ["uploads.example.com"]},
    action={"type": "block"},
)

print(domain.id)
```

Changing the action to `action={"type": "allow"}` creates an allow entry through the same method. Before relying on the block, she accounts for requests that domain entries don't cover, such as pages opened with Claude's fetch tool. The call belongs to the Claude Tag API, a beta open to Claude Enterprise organizations only.